# Migration plan: retiring an API key from a Terraform job

A nightly job applies a configuration with the Anthropic Terraform provider on the Claude API, and it authenticates with an exported `ANTHROPIC_API_KEY`. Automation of this kind should use Workload Identity Federation, which lets a workload exchange an identity token from its identity provider for an access token. Profiles from `ant auth login` are meant for people running Terraform at a terminal.

**Before touching the job**

Set up the three federation objects: a service account, an issuer, and a rule.

**Changes inside the job**

- Add a step that stores the workload's identity token in a file. Where the token comes from depends on the identity provider.
- Provide a federation profile listing the rule, service account, organization, and token file. For a profile called `nightly`, the file is `configs/nightly.json` in the configuration directory.
- Select it by name:

```sh
export ANTHROPIC_PROFILE=nightly
```

**The step that is easy to skip**

Delete `ANTHROPIC_API_KEY` from the job. As long as it is set and the provider block has no `profile` argument, the key outranks the new profile. The provider says nothing about this, so the job could keep running on the old key while the migration looks complete. An exported `ANTHROPIC_AUTH_TOKEN` has the same effect and must go too.

**A fallback to reject**

Someone may suggest moving the key into the provider block during the transition. Don't. Values written in that block end up in plan files, which applies to keys and tokens alike.